**Are `.claude/settings.json` files merged in a multi-repository self-hosted session?**

*My session has three repos, each with its own `.claude/settings.json`. I figured Claude Code merges them, so all the deny rules apply. Right?*

They aren't merged. In a Claude Code self-hosted environment (public beta on Team and Enterprise plans), a session with several repositories reads project settings from the directory it starts in. At most one repository's `.claude/settings.json` takes effect as project settings, and in a project thread none does.

For the other repositories' files, hooks don't run, deny rules don't apply, and `env` values aren't set. A rule or hook that has to hold regardless of the starting directory belongs in `~/.claude/settings.json` on the runner host, which the runner seeds into every session.